**Talking to Claude in Hindi, Japanese, Spanish and more**

Speakers of Spanish, Portuguese, Korean, Japanese, Italian, Indonesian, Hindi, German and French can hold spoken conversations with Claude in those languages. These nine are examples Anthropic listed from a larger set of many more languages that were added at once. They arrived on July 23, 2026, as part of the beta update to Claude's voice mode.